The Anthropic and Accenture guide "Deploying AI from pilot to production," introduced on September 14, 2026, sets out seven considerations for taking enterprise AI into production. They are meant to be settled in chronological order across three stages: before the pilot begins, during the pilot phase, and in production.